**Conditional Access rule for Claude for Intune**

A Microsoft Entra Conditional Access rule can require app protection when employees sign in to Claude for Intune, the managed Claude app for iOS and iPadOS. The rule targets "All resources" and uses Grant = Require app protection policy. Microsoft Authenticator must also be installed on the device. A narrower rule that names only Office 365 or Claude SSO does not cover Claude for Intune.